An administrator of a Claude apps gateway can give a whole group a single monthly budget to draw from together while each member's individual limit stays in place. This capability, called pooled group budgets, arrived in Claude Code 2.1.316 on October 31, 2026. It is configured through the spend limits admin API with `pooled_budget`.